Three environment variables are disregarded by the latest version of the `ant` CLI in one specific case: `ANTHROPIC_API_KEY`, `ANTHROPIC_AUTH_TOKEN` and `ANTHROPIC_BASE_URL`. The case is an API request whose profile (a named configuration file) was given by flag on the command line. This departs from the Anthropic SDK's credential precedence order, where an API key or auth token variable outranks `ANTHROPIC_PROFILE`. The flag with this behavior is `--profile`.